**Past member management, what else can a Claude Enterprise org automate? Please mark what's beta.**

Two options are not marked Enterprise-only, and both are in beta. The Usage and Cost Analytics API takes a key with the `read:analytics` scope, and the IP allowlist endpoints are also open to Claude Console organizations.

The remainder is exclusive to Claude Enterprise:

* Not marked beta: groups, custom-role reads, Claude Academy enrollments, the Spend Limits API and the Plugins API.
* In beta: the Claude Tag API, the project tag endpoints and the Claude Code Managed Settings API.

All of this comes on top of the members, invites and organization info endpoints. Enterprise organizations call the Admin API with an Enterprise Admin API key created in claude.ai.